Anthropic's case study on DXC Technology reports two results in regulated insurance work. With Claude, DXC embeds new regulatory rules in days, a task that historically took 12 to 18 months. The company also stood up a working version of a complex, regulated benefits calculation in eight hours, and that version was 80% right on the first pass.